A contractor runs a fleet-maintenance scheduler in AWS GovCloud (US) and would like Claude Opus 5.6 on Amazon Bedrock to draft work orders. A teammate suggests switching on 30-day storage of prompts, which is what unblocked the model in another account. Someone else begins searching for a program to configure.

Neither step fits this environment. In AWS GovCloud (US), Claude Opus 5.6 is offered only with zero data retention, and only to customers who are eligible for Enterprise Frontier Safeguards. Eligibility is the condition that counts: a customer doesn't set up Enterprise Frontier Safeguards in order to get this access.

What the contractor should do is contact the AWS account team and ask whether the account can use Claude Opus 5.6 in GovCloud (US). The answer tells the team whether the work-order feature can be built on that model there.